**Anthropic's enterprise AI transformation approach came out of work with real companies, right? Which ones?**

Yes, by Anthropic's own account. In "The Enterprise AI Transformation Guide", Anthropic says that it developed the approach while working alongside industry leaders, and it names Cox Automotive, Thomson Reuters and NBIM. The guide gives those three as examples, introducing them with the word "like", so they are not presented as a complete list. The approach has three steps, and its purpose is to drive enterprise AI transformation at scale. Anthropic calls it "a proven three-step approach", and the word "proven" is the company's own description of it.